A SEP number, the identifier of a Model Context Protocol (MCP) proposal, is taken from the pull request number and not from an issue number. SEP-1850 (created 2025-11-20) set this rule and gave its reasons: it removes the race conditions of manual numbering, prevents number conflicts, ties each proposal to its discussion, and keeps review in a single thread. SEP-1850 itself came from pull request #1850. It is now Final and kept as a historical record.